A lengthy debugging session with Claude can meet two effects. Reasoning per request tends to shrink as turns accumulate, so a difficult question near the end benefits from a prompt that asks for more thought. Running at `high`, `xhigh` or `max` effort makes it likelier that the whole `max_tokens` output limit gets spent, so the limit should leave room. Both effects belong to adaptive thinking on Claude Platform, in which Claude determines its own reasoning depth for each request.